**Glob speed in Claude Code 2.1.336**

Glob, the Claude Code tool that finds files by pattern, became faster in large repositories with version 2.1.336, released December 3, 2026. The release changed how Glob treats a pattern that names a folder: the search was confined to that folder alone. For example, this pattern names `src`, so only `src` is searched:

```text
src/**/*.ts
```